On the first test of a new log forwarder at a robotics company, the request succeeds but returns no records. The developer suspects a typo in the filter `activity_types[]=org_security_control_attestation_updated` and starts rewriting it.

An empty `data` array is a valid answer from the Compliance API Activity Feed when reading Security posture activities. The feed contains only changes made after it began recording these activities for the organization. Until someone makes or changes an attestation, a person's recorded statement about a security control, there is nothing to return.

Three steps test the setup:

1. Confirm that the organization has Security posture activities.
2. Ask someone to attest to a control.
3. Wait a while, then send the same request again.

Security posture activities can take longer to become queryable than the feed's usual 1-minute indexing lag, so an immediate retry may still come back empty.